A chief executive at a medical device startup leans into his lawyer's office and asks for a yes or no: is the rival infringing? The lawyer has a chart on screen in which every element of the claim is marked `mapped`, and she is tempted to ask Claude for the verdict.

The `/claim-chart` skill in Anthropic's claude-for-legal `litigation-legal` plugin rules that out. It states: "It does not conclude. Not infringement, not non-infringement, not liability, not non-liability. Ever." The limit covers both of the skill's modes, patent claim charts and civil element charts.

What the skill has Claude deliver is a summary readout with element counts by state, the needs-evidence list or gap list, file paths, and a reminder that every cell is a lead. The plugin's README assigns the rest to her: a lawyer reviews, verifies, and decides.